**My Claude cache pre-warm call runs fine, but real requests never hit the cache. I put `cache_control` on the dummy user message since it's at the end. What's wrong?**

The breakpoint is on the wrong block. In a pre-warm request (a Claude API call with `max_tokens: 0` that fills the prompt cache early), a breakpoint on the placeholder user message keys the cache entry to that placeholder. Your follow-up request carries a different message, so it won't hit the entry.

Move `cache_control` to the last block shared with the follow-up request, typically the system prompt or tool definitions:

```json
"system": [
  {
    "type": "text",
    "text": "Your shared system prompt...",
    "cache_control": {"type": "ephemeral"}
  }
],
"messages": [{"role": "user", "content": "warmup"}]
```